Every lookup made by a birdwatching app's species-identification agent comes back empty. Searches list nothing, and each attempt to open a page ends in an error. The developer had locked down the agent's network and left the list of permitted hosts blank, expecting that to affect only shell commands.

In Claude Managed Agents, an environment with `limited` networking has an `allowed_hosts` list, and that list also governs the `web_search` and `web_fetch` tools of `agent_toolset_20260401`. For a URL on a host that `allowed_hosts` does not match, `web_fetch` returns an error result. `web_search` omits results from such hosts. With no hosts listed, neither tool returns a page or a search result, which explains the symptom.

The fix is to add the field-guide sites to the environment's `allowed_hosts`. Each host added there becomes reachable from the sandbox too.